Before designing anything for a garden-planning app, a Python developer wants the smallest program that proves his AWS account can get a reply from Claude.

Claude Platform on AWS, the Anthropic-operated service accessed through AWS, has a dedicated Python client named `AnthropicAWS`, currently in beta. It handles SigV4 request signing, builds the base URL from the region and sets the `anthropic-workspace-id` header. He installs it with `pip install -U "anthropic[aws]"`, completes the account setup required before API calls, sets `AWS_REGION` and `ANTHROPIC_AWS_WORKSPACE_ID` in the environment, and runs:

```python
from anthropic import AnthropicAWS

client = AnthropicAWS()

message = client.messages.create(
    model="claude-opus-5-6",
    max_tokens=1024,
    messages=[{"role": "user", "content": "Hello!"}],
)
print(message)
```

The call targets Claude Opus 5.6. An organization with a Zero Data Retention (ZDR) arrangement should first check that the arrangement applies to Claude Opus 5.6, because ZDR might not cover every model.